**Active** doesn't always mean that the public can use a Sign in with Claude OAuth app (beta). When you select your organization under **Who can link** on the **Settings** tab and save, the status reads **Active** with no review, yet only members of your Claude Console organization can sign in. Consider your future audience before choosing this: if you open the app to other people later, members can be unable to sign in until Anthropic approves it.